**The "identity_assertion_refused" error type**

"identity_assertion_refused" appears as an `error_type` on the Claude Compliance API activity `mcp_server_managed_auth_token_exchanged` (`GET /v1/compliance/activities`). Under enterprise managed authorization (auto-connect), an identity assertion is issued on a member's behalf and presented to the MCP server's authorization server. This value says that none could be issued for this user and server, so the refusal came before a token exchange was attempted. Example causes are unconfirmed organization membership and an authorization server other than the one an administrator confirmed. It is reported when existing access could not be renewed and, depending on the reason, on first connection. `error_subtype` names the reason.